**Writing the fallback section of our Inference hooks policy. Which missing fields need an explicit default?**

Define a default for two of them. In Inference hooks (Claude Enterprise only), your AI security server returns an allow or deny verdict for each request, and both `actor.groups` and `source.client` can arrive null or absent.

For `actor.groups`, null or absent means the user's groups aren't known. That differs from an empty list, which says the user is in no groups. For `source.client`, null or absent means the app is unknown or isn't one of `"mobile"`, `"desktop"`, `"web"`, `"cli"`, or `"ide"`.

```python
groups = body["actor"].get("groups")
client = body["source"].get("client")
groups_unknown = groups is None   # not the same as groups == []
client_unknown = client is None
```

In this Python example, `body` is the parsed request. Send each unknown case to a default policy that you have chosen.